**Q: Where does Genspark's CTO expect AI models to go in 2026, and is the company acting on it?**

Kay Zhu, Genspark's co-founder and CTO, sees model capability heading in three directions in 2026, according to Anthropic's customer story. The first is effectively infinite context, built through scaffolding around the model. The second is long-horizon agents that can run for hours or days on complex tasks instead of minutes. The third is orchestration models capable of driving fleets of sub-agents in parallel. These are Zhu's expectations, and they shape what Genspark is building next. At the time of the story, the company had internal experiments running against each of the three.